npm 12 installs of Claude Code were improved in version 2.1.346. When npm skips Claude Code's install script, the error now gives the command that fixes the problem, and `claude` exits with status 126. The npm install command is:

```bash
npm install -g @anthropic-ai/claude-code
```

Claude Code's README marks installation through npm as deprecated and recommends other install methods.